**What qualifies as a Linked billing test customer**

The test customer in Linked billing (beta, Claude API) plays the part of a real customer during the first run of the link-and-bill flow. It is a second Claude organization that belongs to the developer, which lets the developer check which organization pays. One condition applies: this organization must pay Anthropic directly. Invoiced billing satisfies that, and so does credit that can pay for these requests.